A consultant has finished a project and wants his agent cut off from an app he used for it. He asks what switching it off really accomplishes.

Apps connected to Claude carry over to Claude Duet, Anthropic's agent, and switching an app off in one place switches it off in both. Disconnecting stops new access from that moment and deletes Claude's copy of the app's sign-in token.

Two things need separate steps. What Claude Duet already learned from the app stays until he deletes his Claude Duet data, which he can do anytime from the app's settings. To cancel access at the service's end as well, he removes Claude in that service's own settings for connected apps.